A cabinetmaker who talks to clients in short, blunt sentences wants his services page redone, but he fears that regular customers will read it and wonder who wrote it. He has seen too many sites that sound nothing like the person who answers the phone.

Anthropic's small-business plugin covers this in its seo-ai-visibility skill. The skill's content rewrite guide tells Claude to read the shared voice profile before writing anything in the owner's name. The reason given is direct: "A page that sounds like a marketing agency wrote it is the exact thing the owner is trying to avoid." For the cabinetmaker, that fixes the order of work. The voice profile is read first, and drafting any page published under his name comes only after that.